**How do I upload a new plugin for my whole organization through the Claude API?**

Use Create Plugin, `POST /v1/organizations/plugins`, which belongs to the Claude API's organization Plugins resource. You upload the files of the Plugin's first version, and that single call produces two things: the Plugin itself, owned by the organization, and its first version.

```
POST /v1/organizations/plugins
```

There is no separate step for making the Plugin and then attaching content, because the initial version's files are part of the create request. When you have newer files for the same Plugin later on, they go to a different endpoint, Create Plugin Version, at `POST /v1/organizations/plugins/{plugin_id}/versions`.